Tools that match command lines on Windows can be served by having Claude Code keep each Bash command in a single argument. On Pro and Max plans (v2.1.319 or later), a managed setting does this when its value is `true`, at the risk that long commands fail. The Claude Code 2.1.335 changelog records it under the name `disableWindowsBashCommandSplit`.